The `fallbacks` request parameter does the same job as the client-side fallback middleware, the beta Claude Platform SDK feature that retries refused requests on listed models. Because of this overlap, the SDK doesn't accept both together: it raises an error saying that `fallbacks` isn't supported with the middleware, and it does so before the request is sent. Either remove `fallbacks` from the request, or send that request from a client that has no middleware.